**Q: I run a little bakery and I've been doing the AI Fluency for Small Businesses course on Claude Academy between batches. Should I block off an hour for the final quiz, or can I fit it into a break?**

A break should be enough. Claude Academy lists the final quiz of AI Fluency for Small Businesses as taking 5 minutes, so an hour is far more than the listed time. The quiz has 7 questions. The passing mark is 80% or higher, so if you have extra time, you could use it to review the quiz topics first: the 4D Framework and its loops, their use in research, business data and everyday workflows, and AI use policies.